After a user interrupts the agent, a reporting tool written by an analytics developer keeps downloading a huge export that nobody will read. She has considered adding her own timer to cut it off.

The Anthropic TypeScript SDK already supplies the cancellation notice. When managed-agents sessions are served from a self-hosted environment (beta), either an interrupt or the 325 s limit can cancel a tool call. A custom tool should honor `context?.signal`, an abort signal taken from the second argument of its `run` function. She passes it to the slow operation:

```ts
run: async (input, context) => {
  const res = await fetch(input.url, { signal: context?.signal });
  return await res.text();
},
```

With the signal forwarded, her download ends when the call is cancelled. The function also has to stay non-blocking, because a `run` that blocks the event loop can cost the self-hosted worker its work item.